**What makes a coordinator roster invalid in Claude Managed Agents**

An archived agent, an agent that doesn't exist, and an agent with its own `multiagent` setting are all disallowed as referenced agents of a coordinator, the last because depth is limited to 1. Duplicates are disallowed too: an ID string and a versioned reference that resolve to the same agent are not distinct, and a second `{"type":"self"}` entry is not permitted. These checks govern the `agents` array of `multiagent` type `coordinator` in the Claude Managed Agents Create Agent request (beta, `POST /v1/agents`, `managed-agents-2026-04-01`), a type for which `multiagent_20261001` is the recommended alternative.